**Owner controls for plugins on Claude Team and Enterprise**

An Owner on a Claude Team or Enterprise plan manages plugins for the organization. Plugins are installable packages of skills, MCP connectors, commands, and agents. The Owner can choose which plugins members are able to add, install some plugins for everyone, and add the organization's own plugins.